Which settings belong in the deployment manifest for an escape-room hint service on Azure? Its developer is using Workload Identity Federation with the Anthropic Python SDK and already has `fetch_entra_token`, a function returning the managed identity's Microsoft Entra token. The client setup shows the variables to provide:

```python
import os
import anthropic
from anthropic import WorkloadIdentityCredentials

client = anthropic.Anthropic(
    credentials=WorkloadIdentityCredentials(
        identity_token_provider=fetch_entra_token,
        federation_rule_id=os.environ["ANTHROPIC_FEDERATION_RULE_ID"],
        organization_id=os.environ["ANTHROPIC_ORGANIZATION_ID"],
        service_account_id=os.environ["ANTHROPIC_SERVICE_ACCOUNT_ID"],
        workspace_id=os.environ.get("ANTHROPIC_WORKSPACE_ID"),
    ),
)

message = client.messages.create(
    model="claude-opus-5-6",
    max_tokens=1024,
    messages=[{"role": "user", "content": "Give a gentle hint for a locked safe."}],
)
print(next(block.text for block in message.content if block.type == "text"))
```

The rule, organization and service account IDs are read with `os.environ[...]`, so this code expects all three to be set. Only the workspace ID goes through `os.environ.get`. The final line picks the first text block from the `claude-opus-5-6` response and prints it.